A dedicated Google account, such as `claude@yourcompany.example.com`, is the account an admin should use when adding a Claude Tag Google connector with Google sign-in. The admin's own account is the wrong choice because the connector is shared: anyone in a channel where it is on can ask Claude to read whatever the account can see in Drive, Calendar, and Gmail. A dedicated account has no access until specific folders and calendars are shared with it, and its activity appears under a separate identity in Google's audit log.